A thinking summary requested with `"display": "summarized"` has a specific delivery time on Claude Opus 5.6 and Claude Sonnet 5.6: in a Claude API stream it arrives only when its thinking block finishes. Nothing of the summary is delivered while that block is still in progress, so the print below waits for the block to finish.

```python
# Anthropic Python SDK
with client.messages.stream(
    model="claude-opus-5-6",
    max_tokens=64000,
    thinking={"type": "adaptive", "display": "summarized"},
    messages=[{"role": "user", "content": "Find the flaw in this argument"}]
) as stream:
    for event in stream:
        if event.type == "content_block_delta" and event.delta.type == "thinking_delta":
            print(event.delta.thinking, end="", flush=True)
```